Retail chains license a point-of-sale help plugin, and each chain reaches Claude through its own cloud provider. The vendor wants answers that name the manual page they came from, and fears building a separate attribution scheme for every provider.

One feature covers them. Search results, sent as `search_result` content blocks through the Messages API, are available with all models on each of these platforms:

- Claude API
- Claude Platform on AWS
- Claude Models on Google Cloud (Anthropic managed)
- Claude Models on Google Cloud (Google managed)
- Amazon Bedrock
- Amazon Bedrock (bedrock-runtime)
- Microsoft Foundry

Each manual page becomes a block with a `source`, a `title` and text `content`, placed in a user message or a tool result. Citations are off by default, so the plugin sets `citations.enabled` to `true`. The setting is all-or-nothing, and mixing enabled and disabled blocks in one request results in an error.